A Google Cloud IAM role on Claude Models on Google Cloud (Anthropic managed) applies to every workspace in the Google Cloud project. For Claude Managed Agents, which is in beta on this platform, granting a role therefore does not confine a workload to one workspace. If a project holds three workspaces, the role is in effect in all three of them.